A developer-productivity lead at a logistics company has been told to roll out an AI coding agent to 150 engineers next month. She has a blank document, no announcement, no plan for keeping interest alive after week one, and no prepared answers for the questions she expects.

The Claude Code communications kit in the Claude Help Center covers these needs in three parts, arranged in the order she will use them. Part 1 is the launch announcement: one primary message in email and Slack formats, with swap-in variants for an executive-sponsored send and for pilot groups. Part 2 is a "tips and tricks" drip campaign of twenty messages, packaged as ready-to-paste Slack or Teams posts to send over time. Part 3 is a quick-reference FAQ and link directory. Each message links to a docs page where developers can go deeper.